**Compaction is compaction. If mine breaks Claude's earlier reasoning, won't the API's own version break it too?**

It won't. Preserved thinking (on Claude Fable 5.1, Claude Mythos 5.1, Opus 5.5+ and other supported models) validates each `thinking` block against the system prompt, tools and messages before it, and it compares the conversation as you sent it. The Claude API's server-side threshold compaction and context editing leave that compared prefix unchanged, so they rank as Tier 0: not an edit, nothing to fix.

Three other patterns rank as Tier 3, meaning they break again on every conversation that reaches them: tail-kept compaction, background compaction (a summary written by a second request and swapped in later) and rolling truncation. Measure those drops and decide. The `compact-2026-09-04` beta makes the keep-tail and background forms append-only.